`login_client_id` and `login_scopes` are the two fields that add the terminal login application to a self-hosted Claude Managed Agents server. They belong in the issuer entry, which is the identity provider's entry under `auth.issuers` in the settings file:

```yaml
login_client_id: 0oa1b2c3d4e5f6g7h8i9
login_scopes: [openid, cma-server.access]
```

After adding both fields, the administrator restarts the servers. Developers can then log in through the identity provider from a terminal and use the `ant` CLI under their own identity.